Encryption and access controls are the two protections that should stand in front of raw data whenever an Electron app built on the Zoom Meeting SDK transports it. Both are called for, and the guidance covers any such transport. The partner-built Zoom plugin, published in Anthropic's knowledge-work-plugins GitHub repository, sets this out in the "Security baseline" of its Setup Guide for the Meeting SDK on Electron, next to rules on the SDK secret and on inter-process communication.